**The `text` block's position in `content`**

The `text` block of a Messages API response holds Claude's written answer. It can follow a `thinking` block, so it may not be the first item in the `content` array. This matters on models such as Claude Opus 5.6, where thinking is always on. With the Python SDK, select the block by its `type`:

```python
import anthropic

message = anthropic.Anthropic().messages.create(
    model="claude-opus-5-6",
    max_tokens=1024,
    messages=[{"role": "user", "content": "Hello, Claude"}],
)
print(next(block.text for block in message.content if block.type == "text"))
```